**How the server command reaches the client**

Everything typed after `node build/index.js` becomes the command that launches the server in the TypeScript client of the Model Context Protocol (MCP) "Build an MCP client" tutorial. Those arguments are handed over like this:

```typescript
const mcpClient = new MCPClient();
await mcpClient.connectToServer(process.argv.slice(2));
```

Launching with nothing after the script makes `process.argv.length < 3` true, so the program shows `Usage: node build/index.js <server_command> [args...]` and sets exit code 1. The argument check, the connection, the `chatLoop()` session with Claude and the `finally` block that runs `cleanup()` all belong to the `main()` function.